**Leftover request options in a shared wrapper**

*Our C# client wrapper dates from Claude Opus 5.5. It sometimes asks for fast mode, and it adds a beta header for bigger batch outputs. Safe to reuse with Claude Opus 5.6?*

Both need attention. Setting `speed: "fast"` returns an error if fast mode isn't available for the Claude Opus 5.6 request, so check availability before switching and update requests that ask for it.

The `output-300k-2026-03-24` beta header raises the output limit for batch requests on Claude Opus 5.5 but has no effect on Claude Opus 5.6. A request whose `MaxTokens` exceeds the standard limit returns an error, so keep batch output within that limit. The field is also `MaxTokens` in Go, `maxTokens` in Java and PHP, and `max_tokens` otherwise.